**Tiny weather lookup on the opening turn**

*Hey! My chatbot usually starts with one or two calls that return a few fields each. I thought programmatic tool calling was free savings, so should I enable it here too?*

The savings come at a price. Programmatic tool calling on the Claude API has a small fixed overhead: the code execution container has to start, and Claude has to generate the script that calls your tools. In return it can save heavily on tool-result tokens and model round trips. With only a couple of calls and small responses there is little to save, and the overhead can exceed the gain, especially on the first turn of a conversation. Your opening lookup matches that weak-fit pattern.